Clusters, projects, database users, and network access are examples of MongoDB Atlas resources that can be managed with a plugin for Claude. The same plugin supports work on the data side: exploring data, managing collections, optimizing queries, and producing code in line with MongoDB best practices. Users get to these functions by signing in with their Atlas account, and the plugin is listed in the Claude marketplace as MongoDB Atlas (Managed MCP).